**Getting an outside event into a Claude Code session**

When a webhook, an alert or a chat message needs to reach Claude inside a running Claude Code session, an MCP server acting as a channel sends it. The server supplies the event's text as a string and can add a map of string keys to string values. These are the `content` param and the optional `meta` param (`Record<string, string>`), and the notification method that carries them is `notifications/claude/channel`. Channels are a research preview feature that Team and Enterprise organizations have to enable explicitly.

```ts
// TypeScript; mcp is the channel's MCP Server instance
await mcp.notification({
  method: 'notifications/claude/channel',
  params: { content: 'build failed on main' },  // meta left out
})
```